At a game studio on Claude Enterprise, a tools engineer keeps a hand-edited spreadsheet of the add-ons used with Claude: which ones exist, which revisions have shipped, and where they came from. It goes stale every week.

The Admin API's Plugins API can fill the sheet automatically. While the Compliance API is on, a Compliance Access Key (the key type used for the Compliance API) with `read:compliance_org_data` can make these Plugins API read calls:

- List plugins, or retrieve one plugin.
- List the versions of a plugin, retrieve one version, and download that version's files.
- List a plugin's installation settings and its shares.
- List plugin marketplaces, or retrieve one marketplace.

A nightly job can list plugins, walk each one's versions, installation settings and shares, and then list marketplaces. When the engineer wants to inspect what a revision contains, the file download call supplies it.